A deal professional using Claude may want to find deals that match certain criteria, or to get a draft memo for an investment committee. With Anthropic's financial services plugins added, each task has its own Skill. Sourcing deals from criteria is handled by `/source [criteria]`. Drafting the investment committee memo is handled by `/ic-memo [project name]`, whose argument is the name of the project.